**Writing the collector address without signal paths**

Claude Desktop on third-party (3P) builds its OpenTelemetry request URLs by adding `/v1/logs` and `/v1/metrics` to a base address, plus `/v1/traces` if traces are enabled. The configured address must therefore leave those suffixes off. A receiver that sits behind a path prefix is supported, since the app keeps the prefix in front of the paths it adds. The base address of the OTLP/HTTP receiver goes in the `otlpEndpoint` key:

```json
{
  "otlpEndpoint": "https://observability.example.com/otlp"
}
```

An address with no prefix looks like `https://otel-collector.example.com:4318`.